**Separating project memory for all users**

An administrator of Claude Desktop on third-party (3P) can stop Claude from reading a project's notes outside the project, and a user's notes inside it, for everyone at once instead of project by project. One cost comes with this: scheduled tasks that run outside a project lose access to the user's memory as well. The change consists of two entries in the `disabledBuiltinTools` list:

```json
[
  "mcp__cowork__memory_list",
  "mcp__cowork__memory_read"
]
```